**I'm new to the team and spend half my day flipping between windows to deal with builds and deployments. A colleague said the Harness plugin lets Claude handle that kind of thing on Harness itself, not just give advice. Did I understand that right?**

Yes, that matches how the plugin is described. The Harness listing in the Claude marketplace says you can ask Claude to ship a build, trace a failed deployment, toggle a feature flag, or check cloud costs. It also states that Claude "acts directly on Harness, no tab switching required." By the listing's account, you make the request in the conversation and Claude carries it out on Harness.